The person who schedules jobs on an institute's compute cluster is asked to run a cell annotation script. Before queuing it, she wants to know what happens once the atlas model is ready and how long the new samples are trained for.

The script is `transfer_labels`, the complete pipeline in the scvi-tools label transfer guide of Anthropic's bio-research plugin. After the scANVI reference model is trained, the function maps the query, which is the unannotated dataset, onto it. `prepare_query_anndata` prepares the data for mapping, and `load_query_data` creates a query model from the reference model. That query model is then trained for at most 100 epochs, with weight decay set to 0.0:

```python
scvi.model.SCANVI.prepare_query_anndata(adata_query, scanvi_ref)
scanvi_query = scvi.model.SCANVI.load_query_data(adata_query, scanvi_ref)
scanvi_query.train(max_epochs=100, plan_kwargs={"weight_decay": 0.0})
```

Predictions are taken from `scanvi_query` after this step.